To reuse a deck stored in a Plus AI workspace while working in Claude, a user can turn to a plugin that finds and uses those existing PowerPoint files. That plugin, Plus AI MCP, can show previews of slides too. Whether a preview is available depends on the Claude interface, since the feature is limited to compatible ones.